**The size index from `assess`**

The size index is a number produced by the `assess` step of the Code Modernization plugin. Its README defines it as a relative measure for ranking systems and says it is "never a schedule or a cost." For very large codebases the README gives separate advice: when a system runs to millions of lines, work through it one module or unit at a time.